**If I start a new Java project with Anthropic's async client class, do I lose any configuration options compared with the regular one?**

You lose none. In the Anthropic Java SDK, the asynchronous client supports the same options as the synchronous client. What changes is the return type: most methods give back a `CompletableFuture`. Create it with `AnthropicOkHttpClientAsync` and hold it as an `AnthropicClientAsync`:

```java
AnthropicClientAsync client = AnthropicOkHttpClientAsync.fromEnv();

MessageCreateParams params = MessageCreateParams.builder()
    .maxTokens(1024L)
    .addUserMessage("Hello, Claude")
    .model(Model.CLAUDE_OPUS_5_6)
    .build();

CompletableFuture<Message> message = client.messages().create(params);
```

No `async()` call appears here, because this client is asynchronous from the beginning. The imports are `com.anthropic.client.AnthropicClientAsync` and `com.anthropic.client.okhttp.AnthropicOkHttpClientAsync`.